The upload endpoint `POST /v1/files` places four requirements on a reverse proxy in front of a self-hosted Claude Managed Agents server. This endpoint belongs to the Files API, which is in preview on self-hosted servers and lets clients upload images and documents for an agent to read. Configure the proxy for that route as follows:

- Accept request bodies of 500 MB.
- Allow a request to last 50 minutes.
- Turn buffering off.
- Set an idle timeout longer than 10 minutes.